Keeping AI systems reliable without creating one more silo is a goal that Datadog says it meets by putting teams on a shared platform. DevOps teams and SRE teams (site reliability engineers) already use the Datadog platform, and the people building AI are brought into it alongside them. The product for which Datadog makes this claim is Datadog Agent Observability, listed on the Claude Marketplace.